Only one PIN should ever be displayed to users in a Zoom Cobrowse integration, and the agent must join with exactly that value. Backend records may hold provisional or debug PIN values, and the Zoom plugin's Cobrowse 5-Minute Preflight Runbook says to keep those off the screen. The PIN it names as the right one to show comes from the customer SDK event `pincode_updated`.